**Q: Sparse matrix error while preparing data for scvi-tools. Fix?**

Convert the matrix to an array. The scvi-tools data preparation reference in Anthropic's Bio-Research plugin (GitHub repository anthropics/knowledge-work-plugins) attributes sparse matrix errors to an incompatible format, and its solution is a single line applied to your AnnData object:

```python
adata.X = adata.X.toarray()
```

Sparse storage as such is not ruled out. When the same reference describes the required data, it says the raw integer counts in `adata.X` or `adata.layers["counts"]` may be sparse. The `toarray()` conversion is its remedy for the case where a sparse matrix error actually appears because the format is incompatible.